**Q: New to this, so bear with me. In the issue triage workflow for Claude Code Action, how does Claude actually look things up on GitHub? It has to see the issue and the labels somehow.**

It goes through a script. The triage example in the Claude Code Action solutions guide tells Claude to use `./scripts/gh.sh` to interact with GitHub, and the prompt lists three commands:

```
./scripts/gh.sh issue view [number]
./scripts/gh.sh search issues "query"
./scripts/gh.sh label list
```

The first command views the issue. The second finds similar issues, which fits the prompt's task of checking for duplicates. The third shows the labels that are available. The example requires `scripts/gh.sh` to exist in your own repository.